PreToolUse and PostToolUse are two components of the Cortex AppSec (Palo Alto Networks) plugin for Claude Code. The plugin's page in the Claude plugin marketplace lists both under "What's included" and gives each a short description of its timing. PreToolUse is marked "Runs before a tool call," and PostToolUse is marked "Runs after a tool call."